A backend developer has told his code-review agent to "Look for security issues" and to "Rate the severity of issues", and he suspects those lines leave too much open.

The system prompt design guide in plugin-dev, the Claude Code plugin development toolkit, treats exactly these lines as examples of vague instructions and pairs each with a specific version:

```
✅ Check for SQL injection by examining all database queries for parameterization
❌ Look for security issues

✅ Provide file:line references for each finding
❌ Show where issues are

✅ Categorize as critical (security), major (bugs), or minor (style)
❌ Rate the severity of issues
```

The specific versions name what to check and how, state the form a location takes (file and line number), and define each severity level. He swaps his two lines for the first and third replacements and adds the file:line requirement for every finding.